The volunteer who maintains a school district's newsletter generator has a free Saturday and wants to move it to the newest version of its Claude model. She asks what to do, and in what order.

Anthropic recommends testing the newer model before switching:

1. Check whether the model has data retention requirements.
2. Work through its migration guide, since changing only the model ID can cause errors.
3. Audit the prompts against the new model.
4. Sweep effort, the parameter governing thinking, tool calling, and self-verification. The default level, and how much the model thinks at each level, can differ from the old model.
5. Compare score and cost per completed task with the current model's.

For the last step she can run past newsletter assignments through both models and price the acceptable drafts.